Seasonal Planner for Etsy is a plugin in the Claude marketplace on claude.com, where its page carries an "Add to Claude" button. According to its listing, the plugin helps Etsy sellers plan seasonal listings. It shows when to prepare for Christmas, Valentine's Day, Mother's Day, Halloween and other US holidays, identifies which of the seller's listings fit, and indicates which tags to change before and after.